**Q: How quickly do input tokens grow when Claude calls tools the normal way and the results are big? Are there real numbers?**

The Claude Cookbook tutorial on Programmatic Tool Calling (PTC), published November 24, 2025, gives a measured case. It ran `claude-sonnet-4-6` in Python with regular tool calling against a mock team expense API. The response that requested eight `get_expenses` calls, one per engineer for Q3, used 2,473 input tokens. The next response used 51,744 input tokens. The mock `get_expenses` function can return several hundred records per employee, each with metadata such as receipt URLs, approval chains and merchant details. The API was deliberately built to return large results in order to show the benefit of PTC, in which Claude writes code that calls tools inside the Code Execution environment.